Letting the platform cache a prompt automatically, from a single request-level setting, is not an option for Claude on Amazon Bedrock's `bedrock-runtime` endpoint. That setting is the top-level `cache_control` field, and an application that uses it needs rework before moving there. Prompt caching remains supported on the endpoint once the request uses explicit cache breakpoints.